**The MCP Inspector client setting that does not survive a restart**

One value in the MCP Inspector web client's install-level configuration is gone once the Inspector process ends: the public address of the Inspector's webhook receiver. It is never written to `client.json`, the file that stores most of the configuration shared by every server, so it applies only while the current process runs. The address is entered by opening Client Settings from the header and filling in the field labeled **Webhook receiver (Events)**.